**Why streaming can survive a gateway that strips a header**

Streaming from Amazon Bedrock to Claude Code can continue even when a gateway loses the header that labels the response format, provided the body itself comes through unchanged. With no label to read, Claude Code treats the data as Bedrock's binary event stream and decodes it that way. This default covers a dropped or blank `Content-Type` header only; a header rewritten to another value causes Claude Code to reject the response.